A pastry chef who sells online classes posts on several social networks and keeps typing the same reply to people who ask for her class schedule. She already works in Claude and wonders whether she can arrange automatic direct messages from there.

Chatamatic is a plugin listed on the Claude marketplace at claude.com/marketplace/plugins/chatamatic. According to its listing, it lets users set up comment-to-DM campaigns on Instagram, Facebook, Threads, LinkedIn and WhatsApp from their AI. DM stands for direct message, and in a comment-to-DM campaign a person who comments or messages a keyword is sent a link, freebie or lead magnet by Chatamatic.

The plugin suits the chef because the setup happens from her AI and the listing names five platforms. To get it, she opens the Chatamatic marketplace page and selects "Add to Claude", which opens in a new tab.